A conference organizer keeps moving session times, and Aisha, the developer behind the company's MCP server, wonders whether she has to hard-code a fresh copy of each agenda every time the schedule shifts.

She doesn't, because of how MCP resources and prompts are added. A resource is data, such as a document, and a prompt is a saved message. To add either one, a developer writes a function in the MCP server's code that returns the data or the message. Aisha writes a function for the agenda that returns the agenda's current text, so whoever attaches it in Claude Code or the Claude app gets the latest session times.

One limit remains: an attached resource shows the data as it was when the message was sent. Data that Claude needs fresh during a task belongs in a tool.